**How to set up the Fastly Agent Toolkit for a Rust Compute app**

The Fastly Agent Toolkit is a Fastly-made plugin in the Claude plugin marketplace, billed as "Fastly development tools and platform skills". It bundles six specialized skills that equip a coding agent with deep knowledge of the Fastly edge cloud platform. These steps apply to a developer who is building a Fastly Compute app in Rust.

1. **Choose skills by workflow.** The skills are installed individually. For Compute apps in Rust, Fastly's own example is to add the `falco` and `viceroy` skills.
2. **Check which local runner fits.** Two skills concern running Compute applications locally. Viceroy provides local WASM-based Compute execution and testing for Rust projects, which is why it suits this case. The other, Fastlike, provides Go-based local Compute execution.
3. **Describe the task.** After installation, the skills activate automatically based on context, so an ordinary request is the way to begin. Fastly suggests this prompt for starting a local server:

```
Set up a local Viceroy dev server for this Compute app
```

4. **Check any VCL in the project.** Fastly's listing also offers a prompt for linting, one of the jobs that Falco performs on VCL:

```
Lint my VCL files and fix any errors
```